Sofie sells apartments for a small agency and keeps her working life in a real estate CRM called Omnicasa. She already uses Claude and wonders whether she can reach her appointments, her homes for sale and her client list from there.

The Omnicasa plugin, listed in the Claude marketplace, is built for this. It lets a user work with their Omnicasa real estate data in Claude, and it covers five kinds of data: agenda, properties, contacts, tasks and messages. Sofie's appointments fall under the agenda, her homes under properties, and her clients under contacts.

To start, she opens the Omnicasa listing in the marketplace and selects "Add to Claude", which opens in a new tab. Access goes through her existing login, since users of the plugin sign in with their Omnicasa account.